The Verification Portal is where an admin accepts Anthropic's Platform Zero Data Retention terms, but some companies sign zero data retention (ZDR) terms outside it. Such a company has an extra step when it creates workspaces to separate ZDR-eligible customers from ineligible ones on the Claude API, Claude Platform on AWS, or Claude Models on Google Cloud (Anthropic managed): it asks its Anthropic account team before sending any traffic through a new workspace.